# On-call playbook: alerts from a chat tag sync

The job behind these alerts copies the `tags` object of claude.ai chats from the Compliance API for a Claude Enterprise organization. `tags` maps each tag key to its current value, as in `{"cost_code": "CC-4410"}`.

## Alert: 503 from List chats or Get chat messages

One possible cause is a chat whose tags the API can't read. Retry with backoff. A failed List chats page does not mean that many chats are affected, because a single chat with unreadable tags is enough to fail the entire page.

## Alert: a chat's tags dropped to `{}`

Check these before assuming that a user removed the tags:

1. **Is the chat now in a project?** Chats in a project report `{}`, and the project's tags are never placed in this field. The chat's own tags come back if it moves out again.
2. **Is `deleted_at` set?** Deleted chats report `{}`.
3. **Is the chat's organization eligible for tags?** If it isn't, the result is `{}`.

Don't search the Activity Feed for a tag event to explain case 1. A move into or out of a project records no `claude_chat_tags_updated` activity.

## Alert: stored value differs from the live value

The job probably selects chats by `updated_at`, and a tag change might not advance that timestamp. Follow `claude_chat_tags_updated` in the Activity Feed, then reread the chat's `tags`.

## Alert: log shows `tkey_` IDs instead of names

This is expected. The activity identifies changed tag keys only by ID and contains neither key text nor values. To see a key's text, get the tag key by its ID using an Enterprise Admin API key that has the `read:project_tags` scope.